**Did the failed reload wipe out the agent's tools?**

Sam operates a long-running TypeScript Agent SDK agent connected to several MCP (Model Context Protocol) servers. After the agent reloads its tool lists, his monitor shows a single red light for "something went wrong", and he restarts everything for fear that tools were lost.

The `RefreshMcpTools` tool gives a finer answer: one entry per server, each with a `status`.

- `refreshed`: the server's tool list was re-queried and the new list was applied.
- `error`: the re-query failed, and the previous tool set was kept.
- `not_connected`: the server has no live connection to query.

```typescript
function check(out: RefreshMcpToolsOutput) {
  for (const s of out) {
    if (s.status === "error") console.warn(s.server, "kept its previous tools");
    if (s.status === "not_connected") console.warn(s.server, "has no live connection");
  }
}
```

An `error` entry therefore does not mean the tools disappeared, and Sam can alert on it separately from `not_connected`.